A parser reading a Claude API stream may see a content block that opens and closes without any delta. Suppose index 0 ends with `content_block_stop`, index 1 has only a `content_block_start` and a `content_block_stop`, and index 2 starts an empty text block:

```text
event: content_block_start
data: {"type":"content_block_start","index":2,"content_block":{"type":"text","text":""}}
```

When the block at index 1 has type `fallback`, this sequence is a handover partway through the response. It comes from server-side fallback, the beta feature (`server-side-fallback-2026-07-01`) that moves a refused request to another model inside the same API call.